`ListComplianceActivities` is the IAM action that Claude Platform on AWS requires for reading the Compliance API Activity Feed, where Access Transparency events record human access by Anthropic personnel. The caller's IAM policy must allow it. A separate action, `UpdateComplianceSettings`, is required for the **Compliance API** toggle that switches the API on. The `AnthropicFullAccess` policy contains both actions.